**How an MCP server learns which person is using Claude**

For an MCP server to know who is behind a request, the person first signs in with their own account at the service that manages users' accounts, called the identity provider. After that sign-in, Claude receives a secret that's temporary and stands for that one person, and it attaches the secret to each request that it makes to the server. This flow belongs to the OAuth sign-in option, and the secret is called an access token.